**Check in the Claude Marketplace**

Check is a US payroll infrastructure platform. Its listing in the Claude marketplace on claude.com sums up the offering in one line: "Run payroll, manage workers, and file taxes via Check." The listing carries an "Add to Claude" link, and it describes a server that connects Claude to the Check Payroll API.

Eight kinds of objects can be managed through that connection. Three of them are the parties to payroll: companies, employees and contractors. Four concern money and tax: payrolls, tax parameters, filings and payments. The eighth is embedded UI components.

The catalogue of operations behind these objects is large. According to the listing, the Check server offers over 270 tools across 18+ toolsets. A tool is a named operation that Claude can call, and a toolset is a group of such tools.

The first three tools on the listing are named for the catalogue itself and not for any payroll object:

- `search_tools`
- `list_toolsets`
- `run_tool`

Going by their names, they correspond to searching the tools, listing the toolsets and running a tool. The entries that follow them on the listing are named for an action and its target within Check, such as approving a payroll or creating a company.